**Near the end of Claude Code Review setup I get a dialog with Code review and Steward checkboxes. What should I tick?**

That's the "Choose what Claude does on these repositories" dialog, which appears after you add your repositories. Keep the Code review checkbox selected. The Steward checkbox is for PR Steward, a separate feature from Code Review. If Steward is selected and you're able to change it, clear it, unless you want PR Steward on these repositories too. Then click Turn on. Use that button to finish: if you close the dialog some other way, you'll have to use the switch under Review in Organization settings > Claude Ship again to turn Code Review on.